**What `path_pattern_count` holds in Claude Tag rule events**

*Where are the path patterns in a Claude Tag domain entry event? I only see a number.*

The number is what the Activity Feed gives you. In `ccr_agent_proxy_rule_created` and `ccr_agent_proxy_rule_updated`, the `path_pattern_count` field holds how many path patterns there are after the change. It doesn't hold their text, and no rule event or credential event includes the text of a path pattern or path prefix.

The count still helps when you compare an event with the previous one for the same `rule_id`: a move from 2 to 3, for example, shows that the entry has one more pattern than before. To see the current patterns, read the domain entry itself. The Claude Tag API is a beta for Claude Enterprise organizations only.